The keyboard shortcuts reference in the Canopy build plan (Anthropic's archived repository anthropics/riv2025-long-horizon-coding-agent-demo) lists four global shortcuts for the JIRA-like Canopy app: Cmd+K for global search, Cmd+[ to toggle the sidebar, C to create an issue when not in an input, and / to focus the filter input. Navigation uses two-key sequences: G then B goes to Board, G then L to Backlog, G then R to Roadmap and G then S to Settings. Pressing ? displays the reference in a modal.